A warehouse inventory agent receives one-line questions from floor staff, so its developer budgeted space by measuring only what staff type. Real requests turn out many times larger.

On the Claude API, everything in the request counts toward the context window, which is all the text the model can reference while generating a response. That covers the system prompt, the tool definitions, and every message in `messages`, including tool results, images, and documents. The agent's stock lookup results, shelf photos, and supplier documents all take space alongside the one-line question. The output Claude generates for the turn counts too, including its extended thinking. A correct budget adds all of these parts together. The `usage` field of each response reports what the request consumed, which gives the developer real figures to check the budget against.